The earnings-preview skill in the Claude marketplace's Earnings Reviewer plugin builds pre-earnings analysis. That analysis consists of estimate models, scenario frameworks and key metrics to watch. The skill is intended for use before a company reports quarterly earnings, and its listed purposes include preparing positioning notes and setting up bull/bear scenarios, that is, optimistic and pessimistic cases.